**PreToolUse skips injected commands in Claude Code**

PreToolUse runs when Claude calls a tool in Claude Code, and it doesn't fire for injected commands. Injected commands are the shell commands that pass a permission check and run while a skill loads. A script registered only on PreToolUse will not see them. To log or block these commands, add a PreSkillShellCommand hook.